The `pia-generation` skill in Anthropic's claude-for-legal privacy-legal plugin defines its product this way: "A PIA is a conversation with the product team, captured." A PIA is a Privacy Impact Assessment. According to the skill, the conversation asks what data, why, how long, who sees it and what could go wrong. The skill's job is to structure that conversation and write the output in the team's format.